**What changes on December 14, 2026 for limited sandboxes?**

*A teammate put that date on our Managed Agents calendar with no note. Our sandbox scripts call the Messages API using a partner organization's key, and the calls succeed.*

Treat that date as your deadline. Claude Managed Agents (beta, header `managed-agents-2026-04-01`) restricts certain Claude API calls that come from cloud sandboxes with `limited` networking. Before December 14, 2026, the API accepts many of the calls that the restrictions cover, and a Messages API call made with another organization's key is one of them. That explains why yours succeed. Under the restriction, such a call returns a 403 error, unless the key comes from one of your trusted organizations. "Many" isn't "all", so some covered calls aren't accepted even before then. Move affected calls out of the sandbox ahead of the date.